One worker that polls without pause and handles all sessions inside a single process is the setup of the self-hosted sandboxes quickstart for Claude Managed Agents (beta), where the worker is the `ant` CLI. When you deploy, you answer two questions. How does the worker pick up work? The options are always-on and webhook-triggered. Where does a session execute? Either in process or in a sandbox per session. The two answers together form the deployment pattern.